Students using Mr. Okafor's homework-help agent keep pasting links to video sites into their questions, and he would prefer that the agent not open links typed into a message. His agent is a Managed Agents agent on Amazon Bedrock, described in the Anthropic Terraform provider as an `anthropic_beta_bedrock_agent` resource. Within the `web_fetch` tool's configuration, `url_sources.user_input` sets whether URLs in the text of user messages may be fetched. It has two values: "all", the default, and "none". There is no `only` or `except` list for this attribute. He chooses "none":

```terraform
tools = [{
  agent_toolset_20260401 = {
    configs = {
      web_fetch = {
        url_sources = { user_input = { none = {} } }
      }
    }
  }
}]
```

URLs from tool results are governed by `client_tool_results` and `server_tool_results`, which both default to "all".